`client.beta().sessions().events().send(...)` delivers a custom tool's output to a Claude Managed Agents session in the Anthropic Java SDK. Its arguments are the session ID and an `EventSendParams` that wraps a `BetaManagedAgentsUserCustomToolResultEventParams`, which names the call and holds the result text. Both classes live in `com.anthropic.models.beta.sessions.events`. The call's `evaluated_permission` is checked beforehand: an `ask` is confirmed before the tool runs, and a `deny` is never run or answered.

```java
import com.anthropic.models.beta.sessions.events.BetaManagedAgentsUserCustomToolResultEventParams;
import com.anthropic.models.beta.sessions.events.EventSendParams;

client.beta().sessions().events().send(session.id(), EventSendParams.builder()
    .addEvent(BetaManagedAgentsUserCustomToolResultEventParams.builder()
        .customToolUseId("sevt_abc123")
        .addTextContent("All 42 tests passed.")
        .build())
    .build());
```